Writing runbooks has sat on Omar's to-do list for a year, because starting from an empty document feels like too much work for his small infrastructure team.

Anthropic's On-Call Kit takes a different starting place, and its fictional web-shop example states this as its point: nothing in that run required writing a playbook from scratch. As the example puts it, "The team's 41 incidents already contained the playbooks; the kit's job was extraction, review, and gating."

Each of the three jobs appears in the run. Mining 33 incidents yielded drafted references and a seeded `lessons.md`. Humans merged and deleted proposed failure classes and set paging thresholds. Eight held-out incidents were replayed as a gate, and a two-week shadow period came before live threads. For Omar, the raw material is his team's past incidents, which the kit's guided setup reads to draft the playbooks.